Dana runs a growth team at a software company and just got approval for a senior product manager. In past hires, she waited for a kickoff call with recruiting, and the job write-up that came out of it looked different every time depending on who took notes.

Claude Cowork has a use case for this called "Open a new role." It is aimed at HR work and estimated at about 10 minutes. Cowork interviews the hiring manager about the position, a conversation known as the intake, and then writes a role spec, the document that defines the job. The result is a consistent spec without the kickoff meeting. Dana would gather her spec template, leveling guide and team charter in a folder, point Cowork at it, and ask Cowork to walk her through the intake before writing the spec in the company's standard format.